Smartwatch screens are tiny, so a developer grading Claude-written medication-free sleep tips wants wordiness to drop while correctness and quality rise. His workaround has been to negate the wordiness score before logging it. The `/claude-api hillclimb` workflow for improving an app against an eval has a direct way to say that smaller is better: `"better": "lower"` on the metric's entry in `_state.json`.

```json
"metrics": [
  {"id": "pass",      "kind": "binary", "label": "Pass"},
  {"id": "quality",   "kind": "judge"},
  {"id": "verbosity", "kind": "float",  "better": "lower"}
]
```

The `metrics` list is optional. Without it, the report infers the metrics from the union of grade keys found in `results.jsonl`. Declaring the list overrides that inference. Order also matters, because the first `binary` metric, or else `metrics[0]`, becomes the report's headline.